**The `claude_code` preset and the resemblance test**

The `claude_code` preset, which loads the Claude Code CLI's system prompt in the Claude Agent SDK, fits a CLI or IDE-like coding tool where a human watches and steers and Claude Code's defaults are wanted. The deciding factor is how closely the agent resembles Claude Code: a coding agent operating in a repository, with a person watching streaming output and directing the work. The further a product sits from that picture, the stronger the case for writing its own prompt.